**Will adding an Owner to a Can view group reduce what they can do?**

*Our reviewers group has a custom role set to Can view for the claude.ai Security posture page. I'm nervous about putting an Owner in it.*

The Owner keeps full control of the page. When several kinds of access fit one member, the first match in this order applies:

1. **Owner**, **Primary owner**, or a custom role with **Owner access**: see, attest, clear attestations, and turn the page off and on
2. **Can manage**: see, attest, and clear
3. **Can view**: see only

An Owner matches the first entry, so the later ones don't come into play. In the same way, a member who qualifies through both **Can manage** and **Can view** gets **Can manage**.